A developer reviewing plugins for his company reads through a command file and asks why it is so insistent about where an output file gets written. A relative path seems simpler to him.

The reason lies in how Claude Cowork runs plugins. In Tribe AI's Brand Voice plugin, `/brand-voice:generate-guidelines` tells Claude to save to `.claude/brand-voice-guidelines.md` inside the user's working folder and explicitly not to use a path relative to the agent's current working directory. In Cowork, the agent runs from a plugin cache directory, not from the user's project. A relative path would resolve against that cache directory instead of the project, so the command anchors the save to the working folder that the user selected.